**Q: Odd one: we set `enduserAttribution` for Claude Desktop. It works on machines configured through the Windows registry but is ignored in our other deployments. Why?**

Capitalization explains it. Claude Desktop v2.37337.1 (2026-10-13) made `enduserAttribution`, with a lowercase "u", an unrecognized key. The setting no longer applied and the deprecation notice stopped appearing. Its replacement is `endUserAttribution`, with a capital "U", and until the new key was set, end-user attribution was on.

The Windows registry was the exception. Registry names ignore case, so the former name still read as `endUserAttribution` there, and those machines kept your value. Everywhere else in your managed configuration, rename the key to `endUserAttribution` for the setting to apply.